Amara's colleague is on parental leave until January, and the onboarding prototype the team needs belongs to him. She hoped an administrator could reassign it to her so she could bring it into Claude.

In standalone Claude Design, only the owner can move an original project on its own, and it can't be given to someone else. Because Amara can open the project, she can move a copy instead:

1. Open the menu next to the project's name.
2. Choose "Duplicate project."
3. Move the copy to Claude.
4. Share it again in Claude, since she owns the copy.

Timing matters. She has to make the copy before the original moves, for example through an organization-wide "Move everything," because a moved project can't be duplicated in the standalone version.